Verifying an answer about a fund means being able to see what it was drawn from. AngelList says in its Claude marketplace listing that a user can ask for the underlying document "to verify on your terms," since each answer arrives with a path leading back to its origin. This is a stated property of AngelList MCP, on which the AngelList plugin for Claude is built.